Giving an entire group access to a skill became possible for Claude Enterprise organizations on August 13, 2026, once an admin switches on group sharing for skills and permits sharing with the group in question. Anthropic published the change in the Claude changelog under the title "Share skills with groups" and labeled it a beta release for the Enterprise account type.